**No user prompting in the product? Onboarding changes**

Whether people can prompt Claude through a product affects how its end customers are onboarded. If the users of a platform's product cannot prompt the model, the situation counts as a special case on Claude Models on Google Cloud (Google managed), to be checked before the regular onboarding steps. The platform then follows the separate rules that the beta Enterprise Frontier Safeguards (EFS) program sets for such products.